A platform engineer at a podcast network is taking a bulk transcription prototype to production. Reading the code, he sees cloud storage keys loaded from environment variables and placed into outgoing requests, and he asks whether the live pipeline should work the same way.

The prototype follows a common pattern. The Zoom plugin for Claude, in anthropics/knowledge-work-plugins, has a Scribe "Samples Validation" reference stating that Zoom Scribe batch mode commonly injects AWS credentials into request payloads. It also says that Zoom's scribe-quickstart sample uses environment-injected AWS credentials.

The reference lists that second point as a caveat: "Production pipelines may prefer pre-signed URLs or short-lived STS credentials only." The wording is a possible preference and not a requirement. The engineer can treat the sample's approach as the demo's choice and evaluate those two alternatives, pre-signed URLs or short-lived STS credentials, before launch.